A team hoping to log history edits quietly, with no failed calls, cannot do so by default on Claude Mythos 5.2 or Claude Fable 5.2. If content before a resent `thinking` block was altered, the preserved-thinking prefix check fails and every account receives HTTP 400 from the Claude API. The record-only `thinking_mismatch_allowed` entry that an unset field yields on some other models does not exist here. Such a request can get through in a single way: set `prefix_mismatch_behavior` to `"drop_block"`, which drops the failing blocks.